A researcher who wants to see where a project could change direction, how often to revisit that picture, how to choose at each fork and what to do when stuck needs four things. They are a visual map of decision points, a schedule for update frequency, criteria for every branch point and a protocol for getting unstuck. Together they form the Decision Tree Map, which Anthropic's bio-research plugin produces through its Decision Tree Navigation skill.